# When cma-dispatcher keeps a session's storage and when it deletes it

`cma-dispatcher` (anthropics/anthropic-cli) gives each CMA session a Kubernetes Agent Sandbox. Its handle, a SandboxClaim on the claim path or the Sandbox on the direct path, takes a name derived from the session id: lowercase, non-alphanumeric runs turned into `-`, shortened to leave room for twelve hex digits of `sha256(session id)` in a 63-character label.

**At worker exit.** When the pod's `worker` container restarts or terminates after collecting its work, the dispatcher consults the API. For an ended or missing session, the claim, Sandbox, pod and volume are all deleted. For any other session the claim gets an `anthropic.com/last-active` stamp and the Sandbox is suspended, which removes the pod but keeps the volume.

**After a dispatcher restart on the direct path.** The restarted process has lost the nonces that pods use to identify themselves. Once a Sandbox's pod is gone, the outcome depends on two things:

| Recorded handoff | Stored workspace claim | Result |
|---|---|---|
| no | no | deleted, recreated by the next handoff |
| no | yes | kept and re-armed |
| yes | either | kept and re-armed |

Re-arming suspends the Sandbox if necessary, creates a fresh nonce Secret and aims the fetch container at it. If any read fails along the way, the handoff fails.

The middle row exists because a volume can contain a turn's files although the handoff record never landed. Consider an operator who changes `-workspace-claim-size` from `10Gi` to `0` and restarts. Sandboxes created earlier still have their claims, and the dispatcher sees this because it checks the stored Sandbox instead of the current flag.